**`deniedMcpServers` entries for claude.ai connectors**

A `deniedMcpServers` entry written in the form `claude.ai <name>` denies the connector with that name. Claude Code 2.1.328, dated November 19, 2026, widened the reach of such entries: they began to apply to the connector in cloud sessions and in self-hosted runner sessions too.

```
claude.ai <name>
```